**Cloud firewall or nftables: which one is the main control for runner VMs?**

*Self-hosted Claude Code runners, running directly on VMs, behind the self-hosted Agent Proxy. What goes on the allow list?*

If you have a network firewall outside the VM, such as your cloud's, treat it as the main control. Let it pass outbound traffic only to the proxy and to the hosts that the VM's own services need, such as your secret manager. One exception applies: while direct access to the Anthropic API is open, allow the Anthropic API there too.

The nftables rule on the VM is then a second layer. It becomes the only layer if you have no network firewall. The Agent Proxy is in public beta.